Maximum iterations of 100 and a maximum change of 0.001 are the Excel settings used to handle the circular reference caused by interest expense. The loop arises because interest affects net income, net income affects cash, cash affects the debt balance, and the debt balance feeds back into interest. Iterative calculation is switched on under File → Options → Formulas, and a circuit breaker toggle goes in the Assumptions tab. This guidance comes from the 3-statement-model skill in the model-builder plugin of anthropics/financial-services.